To clone code from GitHub and push branches back, a Claude Code session running in the cloud must first be granted access to the user's repositories. A user working in the browser can grant it by authorizing the Claude GitHub App. A user working in the terminal can instead run `/web-setup`, provided the command is available; Team and Enterprise members see it only when **Quick setup** is on. These are the two GitHub connection methods for Claude Code cloud sessions.